Every Claude Managed Agents webhook delivery (beta) is a pointer to an object, not a copy of it. The event returns its `type` and an `id`, and the receiving handler reads the object itself with a direct `GET` call. The design has two benefits: each delivery remains small, and a delivery that is retried cannot hand over stale data. Deletion events such as `session.deleted` are the exception to the fetch step, because the object is gone.